It is two in the morning, and an on-call engineer at a travel booking firm has only a terminal open. He wants a single command for the runbook that shows how the company's Claude trace export is set up and how it is doing. His organization calls Anthropic's API directly at `api.anthropic.com`.

The Retrieve a Telemetry Destination endpoint of the Claude API fits, because it reads one OpenTelemetry destination's configuration, state and most recent delivery results. With the destination's `tdst_...` ID in `DESTINATION_ID` and the API key in `ANTHROPIC_API_KEY`, the command is:

```bash
curl https://api.anthropic.com/v1/organizations/telemetry_destinations/$DESTINATION_ID \
    -H 'anthropic-version: 2026-10-21' \
    -H "Authorization: Bearer $ANTHROPIC_API_KEY"
```

The key travels as a bearer token in the `Authorization` header. Claude Platform on AWS and Google Cloud (Anthropic managed) use their own hosts and credentials.